A coworking-space platform wants each member's credential store tagged with the membership ID from its own database. The developer has the tag sitting in a plain Java `Map` and needs to know what shape the SDK expects instead.

Vaults in Claude Managed Agents, which hold MCP server credentials, accept metadata at creation. In the Anthropic Java SDK (beta client), metadata has its own nested builder, `VaultCreateParams.Metadata.builder()`. An entry is added with `putAdditionalProperty`, whose value is wrapped as a `com.anthropic.core.JsonValue` by calling `JsonValue.from(...)`.

```java
import com.anthropic.core.JsonValue;
import com.anthropic.models.beta.vaults.VaultCreateParams;

var metadata = VaultCreateParams.Metadata.builder()
    .putAdditionalProperty("external_user_id", JsonValue.from("usr_abc123"))
    .build();

var vault = client.beta().vaults().create(VaultCreateParams.builder()
    .displayName("Alice")
    .metadata(metadata)
    .build());
```

The key, `external_user_id`, stays an ordinary string, and only the value `usr_abc123` is wrapped. `JsonValue` comes from `com.anthropic.core`, a different package from the vault classes.